**The two standing questions of the MCP Authorization Interest Group**

The Model Context Protocol (MCP) Authorization Interest Group puts two standing questions to every problem pitch before anyone invests in a SEP, a proposal in MCP's SEP process. The first is "Is this a problem worth solving?", which checks for real deployment demand and whether the gap lies in the protocol rather than in one product. The second is "Does it belong here?", which asks whether the right home is the core specification, an official extension in ext-auth, an unofficial extension or an upstream standards body.